**Command history in Claude Code**

Command history is Claude Code's record of the prompts you type. Pressing the Up arrow recalls them, and recall reaches beyond the current session to prompts from past sessions of the same project. A prompt submitted twice in a row is stored as one history entry. As a result, Up steps to the previous distinct prompt without showing the repeated one a second time.